# Two Zoom Team Chat failures compared: unsent messages and unrendered cards

Anthropic's `knowledge-work-plugins` GitHub repository contains a partner-built Zoom plugin for Claude, and that plugin's team-chat skill has a short troubleshooting page called "Message Issues". It separates trouble into two symptoms, and each one sends the developer to a different place. An unsent message leads to the choice of API and its credentials, while an unrendered card leads to the card's JSON payload, the JSON that describes the card.

| Symptom | Where the guide looks | What the guide advises |
|---|---|---|
| Messages not sending | The API in use | Confirm that it is the correct API |
| Card not rendering | The card JSON payload | Validate it against known-good examples; reduce to a minimal card and add components incrementally |

For the sending problem, the guide distinguishes two APIs by what each one uses:

| API | What it uses |
|---|---|
| Team Chat API | A user OAuth token |
| Chatbot API | A bot token plus `robot_jid` |

Suppose a developer's messages are not going out, and the code calls the Chatbot API while supplying a user OAuth token. By the guide's pairing, that token belongs with the Team Chat API, and the Chatbot API needs a bot token and a `robot_jid` instead.

A second developer has a card that will not render. The guide has this developer compare the card's JSON with examples known to be good. It also advises cutting the card down to a minimal form and then rebuilding it by adding components a little at a time.